**Terminal49 in the Claude Marketplace: An Overview**

Terminal49 is a plugin listed in the Claude marketplace on claude.com, at https://claude.com/marketplace/plugins/terminal49. Its tagline is "Track ocean shipments and containers," and the listing carries an "Add to Claude" link through which users add the plugin to Claude.

The listing describes four kinds of work that the plugin supports. It helps users find and monitor ocean shipments and containers, inspect routes and transport events, check which shipping lines are supported, and create new tracking requests.

These jobs are carried out through tools, the named operations that the plugin makes available once it is added. Terminal49 provides 13 of them:

1. `get_container`
2. `get_container_route`
3. `get_container_transport_events`
4. `get_shipment_details`
5. `get_supported_shipping_lines`
6. `list_containers`
7. `list_shipments`
8. `list_tracking_requests`
9. `search_container`
10. `track_container`
11. `list_parties`
12. `summarize_containers`
13. `search_docs`

Four of the names begin with `list_`, five begin with `get_`, and two begin with `search_`. The remaining two, `track_container` and `summarize_containers`, each start with a verb of their own. The listing gives the tool names without parameters or individual descriptions, so the stated purpose of the plugin comes from its one-sentence summary: finding and monitoring shipments and containers, looking at routes and transport events, checking carrier coverage, and starting new tracking requests.